**Q: Isn't batching companies in a Claude financial analysis just a workaround for size? If the big request doesn't fail, I don't see what I gain.**

Avoiding failure is only one reason to batch. Running a financial analysis with Claude in small groups, such as 5-10 companies at a time, has two further benefits. First, each batch receives thorough analysis. Second, you get to see initial findings before you move on, so you can refine your criteria and apply the improved version to the next group. Suppose your first five companies show that a threshold you picked was too loose; you can tighten it before Claude starts on the second batch.